The example inclusion criteria in Section 5.1 of the NIH/FDA protocol template, bundled with the clinical-trial-protocol skill in anthropics/healthcare, contain two customizable contraception items. Females of reproductive potential use highly effective contraception for at least 1 month prior to screening and agree to continue during participation and for an additional `<specify duration>` weeks after study intervention administration ends. Males of reproductive potential use condoms or other methods to ensure effective contraception with a partner.